Agent and Session are two core objects of Claude Managed Agents, which is in beta. An Agent is a persisted configuration holding the model, system prompt, tools, MCP servers and skills. A Session is started afterward and references that Agent. Once the Session is running, communication goes both ways: it streams events back to the developer, and the developer sends user messages and tool results in.